**`anthropic-beta: efs-2026-10-01`**

`efs-2026-10-01` is the beta header value required on the Claude Admin API requests that follow up on a customer-owned storage event from Claude API organization webhooks (beta). It applies both to getting the bucket and to listing workspaces to find the ones affected. The bucket request uses the event's `data.id` in its path and authenticates with an Admin API key or an access token that has the `org:admin` scope:

```
GET /v1/organizations/external_storage/{external_storage_id}
anthropic-beta: efs-2026-10-01
```